Model selection and the effort setting are the two levers for balancing what a task costs in Claude Chat and Cowork. Picking a different model alters capability and cost together: moving from a model like Opus to Sonnet is cheaper per token but less capable. Effort, which sets how thoroughly Claude works before answering, alters the cost while the model's judgment, reasoning ability and pattern recognition stay intact.